Suppose a self-hosted Claude Managed Agents server refuses an agent that has web tools and answers with `400`. If the message mentions a disallowed domain or a maximum content size, the agent exceeds the limits that the server places on what agents can read, and the agent needs updating to fit them. The other case is an agent that requests a web tool while web tools are off. Fix it by enabling web tools server-side or by putting `"enabled": false` in that tool's entry in the agent. You recognize this case by a closing phrase such as `web_search is turned off`.